**Claude in Slack app and new Claude Tag pairings**

Claude in Slack is the earlier app that some organizations used before Claude Tag. For such an organization, pairing a new Slack workspace with Claude Tag is additive. The new workspace is added alongside the existing one and does not take its place. A pairing here means the link between a Slack workspace and the Claude organization that lets `@Claude` run there.